The system prompt of a Claude Code subagent that isn't a fork has two parts: the agent's own prompt and environment details that Claude Code appends. A custom subagent defines its own prompt in the markdown body of its definition or in the `prompt` field. Alongside the system prompt, the initial context holds the full content of every skill named in the agent's `skills` field. Built-in agents don't preload skills.